**I thought `"strict": false` would relax things so my marketplace entry could add skills to a Claude Code plugin. Now it won't load. Why?**

The name is misleading in this case. When the fetched plugin has its own `.claude-plugin/plugin.json` and the `marketplace.json` entry sets `strict` to `false`, declaring even one component field on the entry (`commands`, `agents`, `skills`, `hooks`, `outputStyles`, or `themes`) is a conflict. The plugin fails to load with:

```text
Plugin <name> has conflicting manifests: both plugin.json and marketplace entry specify components
```

You have two ways out. Remove the component fields from the entry, and `plugin.json` is the manifest, just as it is with `strict: true`. Or use `strict: true`, the default, under which Claude Code appends the entry's `skills` to those in `plugin.json`.